**How `limits.max_event_read_bytes` scales with container memory**

Left at its default, `limits.max_event_read_bytes` on a self-hosted Claude Managed Agents server tracks the container's memory limit. The setting caps the bytes of one thread's events that the server reads into memory.

| Container memory limit | Event read limit |
| --- | --- |
| 6 GiB | 1 GiB |
| 10 GiB | 2 GiB |

Increasing the setting by itself risks an out-of-memory server, so the memory limit is the value to raise for longer sessions.